A designer who supports a bank's research team asks how many graphics a post-results note needs and how elaborate they should be. Step 12 of the earnings-analysis skill's workflow answers both; the skill sits in the earnings-reviewer plugin of Anthropic's financial-services repository. It calls for 8-12 charts, focused on quarterly trends and on what's new.

Three style guidelines accompany the count. Charts should focus on trends, meaning quarterly progression. They should highlight changes, namely beats or misses against estimates and estimate revisions. They should also be kept simple and clear, and the skill gives its reason: an earnings update is a fast-turnaround report. For the designer, that means planning for at least eight and at most twelve plain charts, built around movement over quarters or what shifted with this release.